**Q: Python example wanted: Claude Opus 5.6 at high effort for the first exchange, low effort for a simple follow-up, same conversation.**

Use per-message effort (beta) through `client.beta.messages.create` in the Python SDK:

```python
client = anthropic.Anthropic()

response = client.beta.messages.create(
    model="claude-opus-5-6",
    max_tokens=4096,
    output_config={"effort": "high"},
    messages=[
        {"role": "user", "content": "Plan a migration from SQLite to PostgreSQL in three short steps."},
        {"role": "assistant", "content": "1. Export the SQLite data. 2. Create the PostgreSQL schema. 3. Import the data and verify row counts."},
        {"role": "system", "content": [], "output_config": {"effort": "low"}},
        {"role": "user", "content": "Summarize the plan in one sentence."},
    ],
    betas=["mid-conversation-output-config-2026-07-01"],
)
```

The top-level `output_config` stays at `high`. The system message has empty `content` and sets `low`. It follows an assistant turn, so the new level starts at the next user turn, the routine request for a one-sentence summary. The `betas` argument supplies the required beta value.